A stop button in a Claude Managed Agents (beta) app halts the running agent, but it should not report that workflow runs were ended, because the event behind it, `user.interrupt`, ends no workflow run. Archiving a run's threads is something the server does on its own. A thread belongs to a run when its `session.thread_created` event has the run's ID, and not `null`, in `workflow_run_id`.